A termination plan depends on local rules about when the last paycheck is due, whether accrued paid time off must be paid out, which notices the employee must receive, and whether mass-layoff or plant-closing notices apply. Researching those four questions before the plan is finalized, with primary-source citations checked for currency, is the job that Step 3 of `/termination-review` assigns to Claude in Anthropic's employment-legal plugin (claude-for-legal repository).